**`capabilities.server_tools`**

`capabilities.server_tools`, in the Claude API's beta Models API, describes a model's support for two server tools: web search and code execution. Its `supported` value is true when the model supports at least one of them. The `web_search` and `code_execution` entries are true when at least one version of that tool is supported, not necessarily every version. A supported tool can still be rejected for an organization, for example after an admin turns web search off.

```json
{
  "server_tools": {
    "code_execution": { "supported": true },
    "supported": true,
    "web_search": { "supported": true }
  }
}
```